**We've got a BAA with Anthropic and the unified HIPAA configuration, so Anthropic takes care of session data from local Claude Code and Cowork, correct?**

That job belongs to your organization. Claude Code (local mode), meaning Claude Code in the terminal and in the Code tab of Claude Desktop, stores session data on members' computers. So does Cowork (local mode), which is Cowork in Claude Desktop.

Under the unified HIPAA configuration on Claude Enterprise plans, your Business Associate Agreement (BAA) can cover both features, yet securing and deleting the data on those machines remains your responsibility. Keep full-disk encryption on, and wipe a computer when a member leaves.